An owner with only a CSV file can start two commands in Anthropic's Small Business plugin without connecting a tool. One is `/restock`, which otherwise begins from Shopify or Square. The other is `/report-pack`, which otherwise begins from any single data connector. A third command asks for even less, since it requires no connector to start and degrades gracefully. That command is `/monday-brief`.